Writing an organization-wide installation setting that merely matches the marketplace default still has an effect in the Claude Enterprise Plugins API: the organization-owned plugin now holds its own value and ignores future changes to the default. To make it follow the marketplace again, remove the setting for the `organization` target; settings for groups are not touched by that removal. The field that reports the state, `false` after such a write, is `organization_installation_preference_inherited`.